**Learning API features through interactive notebooks**

A developer who wants to see PDF uploads or embeddings demonstrated in working form, rather than only described, can turn to a set of interactive Jupyter notebooks built to show API functionality. Those notebooks are the Claude Cookbooks. A test question in the RAG (retrieval augmented generation) guide dated July 2, 2024 summarized them this way in its expected answer, citing those two features as examples of what the notebooks cover.